**Q: I `@` mentioned a big file in Claude Code and got `not read: too large`. I guess that means Claude can't work with this file at all and I have to split it up?**

Splitting isn't the fix for this message. It tells you that the file was too large to be read through the `@` mention. Ask Claude to read the file by its path instead. If you first wrote `@logs/build.log`, follow up with an ordinary request:

```
Read logs/build.log
```

Until you do, assume Claude hasn't seen the contents, since Claude Code reported the mentioned file as not read.